Players of a chess-coaching app can press a "shorten this chat" button at any moment, including on a blank session or while Claude is waiting for the engine tool's analysis. Both presses end in a 400.

The button sends an on-demand compaction request (beta on the Claude API, header `compact-2026-09-04`), which asks for a summary in place of a reply. The state of `messages` decides whether it is accepted:

- With no `user` or `assistant` content, such as an empty list, the error is `compaction_nothing_to_summarize`. Send at least one `user` or `assistant` message.
- If the last `assistant` turn ends in a tool call with no result yet, send that turn's tool results and then compact.
- On a model with preserved thinking, a message that a thinking block is `bound to a different conversation` means the block failed the prefix check. Handle that error in code, then compact.